The Claude status page lists known service disruptions and maintenance activities. It is the place to check when a Claude login email arrived but its link or code doesn't work, unless the error message is about a phone number during account creation or first login, which is a matter of phone number verification. If the status page shows an ongoing system-wide incident, it is best to wait for service restoration before troubleshooting further.